An organization's IP allowlist can cover the settings page where the allowlist is managed, or that page can stay reachable from any address for the people allowed to change the allowlist. When this setting changes, the Compliance API (`GET /v1/compliance/activities`) logs an `org_ip_restriction_updated` activity holding the new value: true if the page is covered, false if it is open from any address. Unrelated updates and activities predating the field omit it. The field is `ip_allowlist_console_enforced`.